**Q: Hi all, I'm pulling organization analytics with the Java SDK and would love per-user numbers on files moved through connectors. Is that exposed? Anything else new in analytics lately?**

Yes. Anthropic Java SDK 3.25.0 (2026-12-18) added connector file upload and download counts to user analytics.

Two other analytics additions came just before it, both dated 2026-12-16. Version 3.24.0 added each user's tagged request count to the analytics users report, and version 3.23.0 added plugin IDs to organization plugin analytics. Upgrading to 3.25.0 or later gets you all three: the connector file counts, the tagged request counts and the plugin IDs.